On the night concert tickets go on sale, a venue's fan-question bot shows a few declined requests, although the Claude API fallback that retries refusals on another model is switched on.

One explanation is that the fallback model couldn't run. The response helps confirm it: when that model was rate limited or overloaded, `stop_details.recommended_model` names a model. The bot's handler should therefore read this field whenever `stop_reason` is `refusal`. The developer can then retry on another model in the bot's own code, as long as the refusal's category allows a retry.

Rate limiting and overload are not the only cases in which no fallback runs, so the handler should not assume they explain everything. A refusal can also get through because every model declined, which is the most common cause, or because the request skipped fallback altogether.